**Recipe notes that read like telegrams**

Subscribers to a meal-planning newsletter complain that the cooking notes are choppy: articles are missing, sentences lack verbs, and steps run together. The notes come from Claude Opus 5.6 through the Claude API. The developer opens the system prompt and finds an old line, added to keep output short, that tells the model to skip grammar when it saves words.

Here the fix is to delete text. When Claude Opus 5.6's writing is hard to follow, remove outdated style rules from the system prompt, and an instruction to drop grammar for brevity is a typical one. In Anthropic's testing, the model wrote more naturally once such rules were gone, and its text became easier to read.

Ship the edited system prompt in new conversations only. Changing it mid-conversation can fail the prefix check and return a 400 error.